**Q: If someone's laptop never connects again, does their idle Claude Code engine sit on our SSH server indefinitely?**

Not on a Linux or macOS host, provided Claude Desktop is version 1.52386.0 or later. In an SSH remote session, the engine runs on the host, and an idle one ends once 30 days have gone by without Claude Desktop connecting to the remote server on that host. Until it ends, the engine keeps any credential that Claude Desktop handed it. If 30 days is longer than you want, a Linux host lets an administrator set a shorter time. Other events, such as a host restart or someone ending the engine's process, also end it sooner.